**Q: I keep hearing about "Graph" from LaunchNotes. Is it basically a dashboard that pulls from our dev tools, and which ones does it read?**

It does draw on development tools, and Anthropic's case study names three: GitHub, Jira, and Linear. Graph is LaunchNotes' developer productivity product for engineering teams, and it pairs the data from those three tools with analysis by Claude, accessed in Amazon Bedrock. The stated purpose goes past displaying numbers. Graph is meant to help research and development (R&D) teams understand the context behind their development metrics, so Claude's analysis is the part that supplies that context on top of the GitHub, Jira, and Linear data.